Sub-agents are specialized helpers for complex tasks, and they are one of the component types a Claude plugin can include. Each sub-agent has its own focus and a fresh context window. They can run in parallel or in sequence. For example, one sub-agent might research a company while a second pulls data from the CRM and a third scans Slack for context.